The night before setting up an AI assistant for a family law clinic, a supervising attorney wonders whether he has to write out descriptions of how the clinic formats its motions and letters. He does not. The cold-start interview skill in Anthropic's legal-clinic plugin, the professor's one-time setup, works templates-first: when he uploads a document, Claude reads it and matches its format rather than asking him to describe it.

His preparation is therefore gathering files. The interview asks for materials along the way, including the handbook, filing guides, local rules, intake forms, example case files, sample motions the clinic has filed and sample client letters. The target is ten to twenty documents across the interview, and the skill says more is better. He starts it with `/legal-clinic:cold-start-interview`.